**Q: I remember the rule as "every message since turn one gets compared, forever." Does that still hold after the Claude API's threshold compaction runs?**

No. On models with preserved thinking, such as Claude Opus 5.5 and Claude Mythos 5.1, the API validates replayed `thinking` blocks against the conversation you send, but the check on `messages` restarts at a threshold compaction block, which comes from the API's own compaction. Messages sitting before the last such block are left out of the comparison. `prefix_diff.py`, the script that diffs consecutive captured requests, follows the same rule and tells you when it compared from a compaction block. The restart concerns `messages`. Client-side compaction is a different matter, because rewriting earlier turns in your own code counts as an edit.